A successful request for one RBAC (role-based access control) Group through the Claude API comes back, in the reference example, with status 200 and a JSON object. That example carries the group's `id` and `name`, a `role_ids` array, the `source_type` and `type` strings, and the two timestamps `created_at` and `updated_at`. The object's type name is `BetaRBACGroup`, and it is what the Get RBAC Group endpoint returns. This beta organization endpoint is limited to Claude Enterprise organizations.